**I wrapped my Claude Tag Bundle updates in exponential backoff for 503s. Good enough?**

Not for every organization. If your Claude organization stores its data outside the US, a Claude Tag API request that adds to a Bundle returns `503` on every try. Backoff would just repeat the same failure, so put a cap on the attempts. This applies to adding repositories, plugins, credentials, and domain entries, and updating a credential or domain entry counts as adding.

Requests that only remove are allowed for such an organization. Be careful with them, because you might be unable to add back what you remove. The Claude Tag API is in beta and limited to Claude Enterprise organizations, and your Anthropic account team can confirm what yours can change.